**`trusted_device_id` and `revoked_count` on `trusted_device_revoked`**

`trusted_device_id` and `revoked_count` are optional, nullable fields of the `trusted_device_revoked` activity in the Claude Compliance API (`GET /v1/compliance/activities`), which records trusted devices being removed from a user's account. `trusted_device_id`, for example "tdev_...", is set when a single device was removed and is absent when several devices were removed at once. `revoked_count` is the number of devices removed. It is set when a security action removed all of the user's trusted devices at once, and it is absent for a single-device removal.